# Which Claude Code managed settings resource to call (Rust SDK, beta)

An organization's Claude Code managed settings sit behind `client.beta().organization().claude_code().managed_settings()` in the Anthropic Rust SDK. That path splits into three sub-resources, all under `/v1/organizations/claude_code/managed_settings/`. RBAC stands for role-based access control.

**For the managed settings configuration, use `configuration()`.** `retrieve(ConfigurationRetrieveParams)` is a `GET` and `update(ConfigurationUpdateParams)` is a `POST` on `/v1/organizations/claude_code/managed_settings/configuration`. Either call returns `BetaClaudeCodeManagedSettingsConfiguration`.

**For one particular RBAC group, use `rbac_groups()`.** The path is `/v1/organizations/claude_code/managed_settings/rbac_groups/{rbac_group_id}`.

- Read with `retrieve(RbacGroupRetrieveParams)` (`GET`), which returns `BetaClaudeCodeRbacGroupManagedSettings`.
- Write with `set(RbacGroupSetParams)` (`POST`), which returns the same type. This resource has no `create` and no `update`.
- Remove with `delete(RbacGroupDeleteParams)` (`DELETE`), which returns `BetaDeletedClaudeCodeRbacGroupManagedSettings`.

**For an overview across groups, use `rbac_groups().list(RbacGroupListParams)`.** It sends `GET /v1/organizations/claude_code/managed_settings/rbac_groups` and returns `Page<BetaClaudeCodeRbacGroupManagedSettingsSummary>`. The items are summaries, a different type from the one that `retrieve` returns.

**For the RBAC group default, use `rbac_group_default()`.** It pairs `retrieve(RbacGroupDefaultRetrieveParams)` (`GET`) with `update(RbacGroupDefaultUpdateParams)` (`POST`) on `/v1/organizations/claude_code/managed_settings/rbac_group_default`, and both return `BetaClaudeCodeRbacGroupDefaultManagedSettings`.

Only `rbac_groups()` has an ID in any of its paths, and it is the only one of the three with `list` and `delete`.